Return (Enter on Windows) takes you into the slide in the Claude Slides editor, where Claude's presentation decks are edited. The slide counts as a single Tab stop, and its objects sit inside it. Once inside, Tab and Shift+Tab move to the next and previous object, and Tab doesn't leave the slide. Home and End reach the first and last object. Pressing Return on a group moves inside that group. Escape goes back out to the slide, while Shift+Return (Shift+Enter on Windows) goes up one level from inside a group.